# Troubleshooting: Remove Federation Rule Workspace (Claude API, beta)

This entry covers problems with `DELETE /v1/organizations/federation_rules/{federation_rule_id}/workspaces/{workspace_id}`, the beta Claude API call that disables a workload identity federation rule for a workspace.

**The request fails when it is sent with an Admin API key.** Admin API keys are not accepted here. Replace the key with an OAuth access token that carries the `org:admin` scope. Such a token comes from running `ant auth login --scope org:admin` or from a workload identity federation rule.

**The token has `org:admin`, but one particular rule cannot be managed.** Look at that rule's `oauth_scope` value. An OAuth token lets you manage rules whose `oauth_scope` is `workspace:developer` or `workspace:inference`. When the rule has any other scope, you may need a Console session instead of the token.

**The response has HTTP status 403.** Read `error.details.error_code` in the response body. This endpoint lists one specific code, `sandbox_egress_restricted`, and it comes with status 403. Like every method in the API, the endpoint can also return the general HTTP errors, so check that field before you conclude that `sandbox_egress_restricted` is the code you received.

**The same DELETE succeeded twice.** That result is expected. The operation is idempotent, and it succeeds even if the rule's enablement for the workspace is already gone.

**It is unclear whether an earlier attempt went through.** Send the request again. Because an already removed enablement does not cause a failure, there is no need to check the state before retrying.